**Q: We run Slack Enterprise Grid, and `@Claude connect` gave our Org Admin two codes. Which goes into Claude Tag setup?**

Paste the one that begins `enterprise_`. On Enterprise Grid, when a Slack Org Owner or Org Admin sends `@Claude connect`, Claude's reply includes two pairing codes with different reach:

- The code beginning `workspace_` pairs only the workspace where the admin sent the command.
- The code beginning `enterprise_` pairs the whole Grid.

Enter the `enterprise_` code in the **Paste the pairing code** field at `claude.ai/admin-settings/claude-tag`. Pairing requires the Owner role in a Claude organization on a Team or Enterprise plan, and pairing codes expire 15 minutes after they're issued.